**Q: Just checking that I've understood the Zoom plugin's Video SDK for Web example: the event listeners get torn down when the connection state becomes 'Closed'?**

That's correct. The example cleans up on leaving a session by listening for `connection-change`, the event that reports connection state changes, and calling `eventHandler.destroy()` when `payload.state === 'Closed'`. Here `eventHandler` is an instance of `ZoomEventHandler`, the example class that registers the app's listeners and whose `destroy()` method removes each stored one with `client.off`. Other states, such as 'Reconnecting', don't trigger the cleanup in this listener:

```javascript
const eventHandler = new ZoomEventHandler(client, stream);
eventHandler.init();

// Cleanup on leave
client.on('connection-change', (payload) => {
  if (payload.state === 'Closed') {
    eventHandler.destroy();
  }
});
```